`thinking.display: "summarized"` is the setting that opts back into thinking summarization on Claude Opus 4.8 and Claude Opus 4.7. The `claude-api` Agent Skill's `/claude-api migrate` subcommand adds it while moving code to one of those models, on the condition that the application surfaces Claude's reasoning to its users. This part of a migration is called silent default handling.